**How do I decide which of our Claude API endpoints deserve streaming? Some feed a UI, others feed cron jobs and webhooks.**

Ask of each endpoint whether a person watches the response arrive. Streaming, which delivers output as it is produced, shortens the wait people feel more than it shortens the total time.

For a UI where someone reads the reply as it appears, streaming is a sensible change to propose if the code doesn't already do it. Describe the benefit honestly as mostly a perceived one. For cron jobs, webhooks and any other caller that nobody watches, don't pursue it as a latency lever. As with any change, call streaming a win only after your eval shows quality held and a measurement on that workload shows the wait fell.